Sessions with async tools place one more duty on a reconnecting client in Claude Managed Agents (beta). The client still opens a new stream, lists the event history and skips live events whose IDs the history returned. Beyond that deduplication, it looks through the history for tool calls that are still waiting for the application's answer, and it answers each of them.